Rotate Tunnel Token, an endpoint of the Claude API's Tunnels API, can be called with curl. The command below sends the required beta header and an empty JSON body, and it gets back a fresh connector token for the tunnel whose ID is in `$TUNNEL_ID`. Established connections are not severed, but a connector restarted later must use the new value. The Tunnels API is in research preview and may change without a deprecation period.

```bash
curl https://api.anthropic.com/v1/tunnels/$TUNNEL_ID/rotate_token \
    -H 'Content-Type: application/json' \
    -H 'anthropic-version: 2026-10-21' \
    -H 'anthropic-beta: mcp-tunnels-2026-06-22' \
    -H "Authorization: Bearer $ANTHROPIC_API_KEY" \
    -d '{}'
```